Before users can sign in to an OAuth-protected remote MCP server from Claude, the authorization server has to know Claude as a client. Sometimes the developer or the customer does the setup: the developer creates a client for Anthropic to hold, or every customer enters a client of their own at connection time. In the other two cases Claude acts for itself, either by registering through Dynamic Client Registration (DCR) or by presenting a Client ID Metadata Document (CIMD). Each of these four routes gives Claude its OAuth client identity.